Anthropic's multitenant application `anthropic-cmek-client-us` is the identity that uses your key when you set up customer-managed encryption keys (CMEK) for Claude Platform or Claude Enterprise with Azure Key Vault. Its client ID is `8635ae1a-3e5d-44e8-a4ed-e0f614466f87`. The Azure setup steps exist to give this one application access to your key. Use that name and client ID and no others, and never accept a name or ID that someone sends by email or chat.